**Pinning a Claude Code version in a dev container**

*We reference `ghcr.io/anthropics/devcontainer-features/claude-code:1.0`, so I assumed our Claude Code version was locked. Builds still pick up new releases. Why?*

The `:1.0` tag pins the install script of the Claude Code Dev Container Feature, not the CLI. The feature always installs the latest Claude Code release, and Claude Code auto-updates inside the container by default.

For reproducible builds, drop the feature and install a specific version from your Dockerfile, replacing `X.Y.Z` with the release you want:

```dockerfile
RUN npm install -g @anthropic-ai/claude-code@X.Y.Z
```

Then disable auto-update in `devcontainer.json` so the pinned version stays in place:

```json
"containerEnv": {
  "DISABLE_AUTOUPDATER": "1"
}
```